After renaming a build folder, Noor finds that her local MCP server check fails right away, and the last line of output, the only one her script keeps, says little about why. She runs the server over stdio, meaning the MCP Inspector CLI spawns the command itself:

```bash
mcp-inspector --cli node build/index.js --method tools/list
```

The run exits `14` with the code `server_exited`, which means a stdio server never came up: either its command couldn't be spawned, or it exited before answering. The diagnosis is the server's own stderr, which the CLI prints above the error envelope, its one-line JSON failure report.

Noor's filter, `2>&1 | tail -1 | jq .error`, shows only that envelope and discards the lines above it. On a `14` she reruns the command unfiltered and reads what the server printed.